**Q: I'm designing the setup screen for a tool that reads Claude usage data for many customers. What credential should it ask each customer for?**

Ask first what kind of organization the customer has, because the Usage and Cost Analytics API (in beta) takes a different credential for each:

- **Claude Console organization:** a Console Admin API key, or another Admin API credential, for example an access token carrying the `org:admin` scope.
- **Claude Enterprise organization:** a key with the `read:analytics` scope.
- **Claude Models on Google Cloud (Anthropic managed) or Claude Platform on AWS:** neither of the above. Requests there use the cloud platform's own credentials.

A single field labeled "Admin API key" would fit only the Console customers who authenticate with a key, so the screen should branch on organization type and platform.